**Does "idle" mean "done" for a Claude Managed Agents session? Honestly the name confuses me.**

Only sometimes. A `session.status_idle` event carries a `stop_reason`, and its `type` tells you which case you are in. The value `requires_action` means that the session is waiting on your client, so the turn is still open and you must keep streaming. With any other stop reason, the loop can break. In Python:

```python
for event in stream:
    if event.type == "session.status_idle":
        if event.stop_reason.type != "requires_action":
            break
    elif event.type == "session.status_terminated":
        break
```

Here `stream` comes from `client.beta.sessions.events.stream(session_id=session.id)`. A loop that breaks on every idle event walks away while the session is still waiting on it.